Rakuten's pilot of agents with memory involved agents that remembered what went wrong in past sessions and avoided repeating those mistakes. Yusuke Kaji, General Manager of AI for Business at Rakuten, reported the outcome in a Q&A with Anthropic about Claude Managed Agents. Initial critical errors dropped by 97%, he said, and cost and latency were down more than 30%, without any loss in output quality.